Knitters asking a pattern-adjustment bot for help occasionally receive nothing, and no error is logged. Its post-refusal retry loop swallows every exception, so when the final try fails, nobody finds out.

The Python pattern for fallback credit recovery (Claude API beta, header `fallback-credit-2026-07-01`) avoids that. `attempts` lists pairs of messages and an optional credit token, with the simplest retry last. `send` wraps `client.beta.messages.create` with a model, messages and token.

```python
numbered = enumerate(attempts, start=1)
for index, (retry_messages, retry_token) in numbered:
    try:
        response = send("claude-opus-4-8", retry_messages, retry_token)
        break
    except anthropic.BadRequestError:
        if index == len(attempts):
            raise
```

The first success breaks out of the loop. A 400 error, raised as `anthropic.BadRequestError`, moves on to the next attempt. Because numbering starts at 1, `index == len(attempts)` identifies the final attempt, and its failure is re-raised to the caller. The SDK handles the 529 error for temporarily unavailable redemption on its own.